**k12-teacher-skills: how many skills, and what are they called?**

Four. The anthropics/k12-teacher-skills repository, which contains the agent skills included with Claude for Teachers, has these:

- `k12-lesson-plan-creation`, which builds new standards-aligned lesson plans
- `k12-lesson-differentiation`, which adapts an existing lesson into tiers and for specific student needs
- `k12-lesson-prep`, which helps a teacher prepare a lesson they already have
- `k12-check-for-understanding`, which builds a short formative check for a math standard

Each name begins with the `k12-` prefix. One of the four creates a lesson, two start from a lesson that already exists, and one produces a check on student understanding.